Whether a settlement deserves a lawyer's attention depends on two things: a novel theory or a big number. Either one earns the review-worthy tier, and without them a routine settlement is left out. For enforcement actions the question is fit, with a sector match counting as material, a related-practice match as review-worthy, and no match at all as FYI or skip. These classification rules belong to reg-feed-watcher, the feed-checking skill in the regulatory-legal plugin of Anthropic's claude-for-legal GitHub repository.